**Are thinking titles blocked or merely uncovered under HIPAA readiness?**

*From what I'd read, the Claude API may let HIPAA-ineligible features through. Does `display: "titles"` slip through as well?*

No, this one is enforced. Thinking titles are requested on `/v1/messages` with `display: "titles"` and the beta header `thinking-display-titles-2026-12-01`. When a HIPAA-enabled organization sends that header, the API returns a 400 error, because thinking titles aren't HIPAA eligible.

The picture differs for zero data retention (ZDR): thinking titles are eligible under both Legacy ZDR and the beta Enterprise Frontier Safeguards ZDR. The `thinking` feature itself, apart from titles, is eligible for ZDR and HIPAA readiness, so a HIPAA-enabled organization can use thinking and leave the titles header off.